A home-renovation planner wants its conversation summaries to preserve measurements and paint choices. The developer writes one line of guidance for the Claude API's summarizer, expecting it to be added to the default prompt. Some attempts then end with `stop_reason: "tool_use"` and no summary.

In on-demand compaction (beta `compact-2026-09-04`, field `"compaction": {"type": "summarize"}`), custom `instructions` replace the server's summarization prompt whole. Nothing of the default remains, so the custom text must itself ask for text only and no tool call. The request runs under the conversation's `tools`, which makes that sentence worth stating plainly.

A suitable text for the planner is: "Summarize the conversation, keeping every measurement and paint choice. Reply with text only and do not call any tool."

A blank `instructions` value counts as absent, so the server's own summarization prompt applies in that case.